Claude Code Action places two limits on how Claude takes part in GitHub's pull request review process. Claude cannot submit formal GitHub PR reviews. It also cannot approve pull requests, and the action's documentation gives security as the reason for that second limit. Claude can still analyze PR changes and give detailed feedback, which it delivers by updating its initial comment.